One company runs Claude in two places: an internal bot that helps its own staff search engineering notes, and a gateway that forwards outside developers' prompts to the Claude API. The architect wants to know which traffic Anthropic expects to see split by customer.

The relevant Claude Platform feature is the user profile, which lets Anthropic tell one end customer's requests apart from yours and from other customers'. User profiles are meant for organizations that offer Claude in a product or service to people outside their company, and that includes gateways, routers, and resellers. The gateway therefore falls within their scope. The internal bot is the company's own usage, which needs no user profiles.

Whether profiles are required for the gateway depends on who the requests are for. If Anthropic hasn't said, the architect asks the account team, or Anthropic support if there is none.